Mounting a GitHub repository into a Claude Managed Agents session (beta) brings in more than source code: skills kept in the repository are loaded too. The lookup happens once per session and is based on whatever was checked out when the session started, which means skill files added later in that session are not discovered. The place the platform looks is the `.claude/skills` directory in the repository's root.